# Decision Guide: Does the Airtable Connector Fit the Task?

Three questions help to decide whether the Airtable connector for Claude suits a piece of work.

**Would structured internal data inform the conversation?** This is the situation that the connector's marketplace listing singles out. It describes Airtable for Claude as ideal anytime a user needs quick access to structured internal data to inform a conversation. When that data is kept in Airtable, the case matches the listing's description.

**Is Airtable data the raw material for something being made in Claude?** The connector lets a user treat what is stored in Airtable as input to work under way in Claude. A landing page is the illustration that the listing offers: the content has already been organized in Airtable, and the page is built from it in Claude.

**Does the needed operation appear among the tools?** The connector offers 12 tools, and comparing the task with their names shows what kinds of operation are covered. In alphabetical order they are:

- `create_field`
- `create_records_for_table`
- `create_table`
- `get_table_schema`
- `list_bases`
- `list_records_for_table`
- `list_tables_for_base`
- `ping`
- `search_bases`
- `update_field`
- `update_records_for_table`
- `update_table`

Apart from `ping`, each name joins a verb (create, get, list, search or update) to an Airtable object such as a base, table, field, record or table schema.